"Configure Claude" is the second teaching section of the Claude Academy course "Claude Code in action". It contains four lessons, listed in this order: "A CLAUDE.md that follows", "Verification skills", "Permission modes" and "Hooks". With four lessons, it is the largest section in the course, and it sits between "Steer the work" and "Automate repeat work".